# Pairing session: adding a second question to a Claude tool agent

Two developers look at a Python SDK function that drives `claude-opus-5-6` through the Claude API. `client` is `anthropic.Anthropic()`, `SYSTEM` is the system prompt, `get_record` is a tool definition with an `id` input, and `RECORDS` is the dictionary that it looks up.

```python
messages = []

def ask(question: str) -> None:
    messages.append({"role": "user", "content": question})
    while True:
        response = client.messages.create(
            model="claude-opus-5-6",
            max_tokens=16000,
            thinking={"type": "adaptive", "display": "summarized"},
            system=SYSTEM,
            tools=[get_record],
            messages=messages,
        )
        messages.append({"role": "assistant", "content": response.content})
        if response.stop_reason != "tool_use":
            break
        results = [
            {
                "type": "tool_result",
                "tool_use_id": block.id,
                "content": RECORDS.get(str(block.input["id"]), "Not found"),
            }
            for block in response.content
            if block.type == "tool_use"
        ]
        messages.append({"role": "user", "content": results})
```

**Ines:** Users want to keep asking after the first answer. I planned a function that copies the earlier thinking forward.

**Tom:** Skip it. `messages` lives outside `ask`, and each response was appended whole, so the thinking is stored there. Call `ask` again with the new question.

**Ines:** What if a response arrives without a thinking block?

**Tom:** That is possible with adaptive thinking. A turn's first response can be a lone `tool_use` block. This code filters on `block.type` and never assumes a position, so it needs no extra branch.

**Ines:** And two tool calls in one response?

**Tom:** The comprehension builds a `tool_result` for each `tool_use` block, matched by `tool_use_id`, and they travel together in one user message. The loop ends once `stop_reason` is something other than `tool_use`.

**Ines:** Must we own this loop ourselves?

**Tom:** No. Claude's tool runner runs the same loop for us if we prefer not to write it.